Getting email, Instagram, Facebook Messenger or WhatsApp Business into a Chatway inbox involves knowing what is already linked and what each channel requires. A skill in the Claude marketplace plugin WooCommerce Customer Support by Chatway handles the connection, looks at which channels are in place already, and sets out the requirements channel by channel. Its name is `chatway-connect-channels`.